**How do I spot a progress update while streaming from the Claude API?**

A progress update, the note a supported model such as Claude Opus 5.6 writes before a tool call, streams as a `thinking` block: `thinking_delta` events, then a `signature_delta`, all before the tool call's block opens. With `display: "updates"` and the `thinking-display-updates-2026-08-18` beta, classify the block as an update as soon as one delta has text. Waiting several seconds before an update is normal.

```sse
event: content_block_start
data: {"type":"content_block_start","index":1,"content_block":{"type":"thinking","thinking":"","signature":""}}

event: content_block_delta
data: {"type":"content_block_delta","index":1,"delta":{"type":"thinking_delta","thinking":"Tokens in auth.py last an hour. Checking whether session.py refreshes them."}}

event: content_block_delta
data: {"type":"content_block_delta","index":1,"delta":{"type":"signature_delta","signature":"Es8CCkYICxIM..."}}

event: content_block_stop
data: {"type":"content_block_stop","index":1}
```